For raw video and share data, the Zoom Video SDK for Linux defines both a pipe and a sink, the sink being the side that receives data. The Zoom plugin for Claude records the pair in its Linux API reference, where each description covers video and share together. The class acting as the sink is `IZoomVideoSDKRawDataPipeDelegate`, and the class acting as the pipe is `IZoomVideoSDKRawDataPipe`.